"We don't click through dashboards here; everything is a script," says the lead of a parcel-locker network's platform team. They run a Claude workspace for each region and want every one of them to send safety data to a company-owned Amazon S3 bucket.

That goal is customer-owned storage in Enterprise Frontier Safeguards (beta), which holds a workspace's Sealed Safety Data in your own cloud account. Two setup routes exist for Amazon S3: the Claude Console and the Admin API. For a team that scripts its setup or looks after many workspaces, the Admin API is the better match, since it can register, check, and attach the bucket.

The no-dashboard rule needs one exception. The setup file comes only from the Claude Console, so an Organization Admin has to get it there even when the API handles most other steps.